**Why do long sessions compact at 200K when our provider takes 1M tokens?**

*Claude Desktop on third-party (3P), model served through our own deployment, which definitely accepts 1M-token requests.*

A session compacts a long conversation to fit the context window that it *assumes* for the model, and it does so even if your provider would accept more. For some IDs, such as an unrecognized gateway alias, that assumption is 200K tokens.

Declare the larger window on the model's entry in `inferenceModels`, the model list. Use `behavesAs` for a gateway alias of a Claude model with a native 1M window, and `supports1m` with `prefer1m` for any other model served at 1M. Do this only for a model that really accepts the larger requests.